Two servers got the same short cleanup period for old safety reviews, and they reacted differently. At this ticket-resale platform, the staging server for self-hosted Claude Managed Agents refuses to start, while production boots and keeps reviews longer than the developer asked.

The cause is a floor on `risk_detection.retention_age`, the setting for how long risk detection keeps its session reviews and past checks. The shortest effective value is `672h`.

Staging has `serve: true` written explicitly under `risk_detection`, and in that case a value under `672h` keeps the server from starting. Production leaves `serve` unset and offers risk detection, so it uses `672h` in place of the shorter value and still deletes data, irreversibly.

A value at or above the floor avoids both behaviors:

```yaml
risk_detection:
  serve: true
  retention_age: 672h
```

Apply the change after editing the file.